Porting a slide deck outline generator to Azure raises one question for its developer. The old first-party version kept model work inside the United States with a single request field, and she wants the same behavior when Claude is reached through Microsoft Foundry.

That field, `inference_geo`, controls where model inference runs on the first-party Claude API, Claude Platform on AWS and Claude Models on Google Cloud (Anthropic managed), for Claude 4.6 and later models. On Claude in Microsoft Foundry it is not applicable, so carrying `inference_geo: "us"` over does not give her what she wants.

The Foundry route works through the deployment. Deployments hosted on Azure can use the US Data Zone Standard deployment type, which keeps inference within the United States. She drops the parameter from the ported request code and selects US Data Zone Standard for the Azure-hosted deployment that the generator calls.